Where in the Google Cloud console do you start when Claude Opus 5.6 refuses your calls with `requires data sharing`? The maker of a board-game rules helper, built on Claude Models on Google Cloud (Google managed), has been hunting for a single switch.

Turning on data sharing takes several steps, and it gives Anthropic access to your prompts to Claude Opus 5.6 and its responses. Leave it off if you need zero data retention. The first two steps are:

1. Open Model Garden and consent to the Advanced AI Safety Addendum for the project.
2. On the Claude Opus 5.6 model card, click **Enable**, answer the questions, and accept the terms.

Step 2 changes for customers with a private offer: they accept the offer in Cloud Marketplace instead, then enable the model's location with the `enableModel` API. A `setPublisherModelConfig` request for each location you use finishes the job.